**I'm pretty new to all this and haven't written a line against Anthropic's API yet. Is there some place where I can just poke at a model or a feature first and see whether it does what I need?**

Playground in the Claude Console serves that purpose. It lets you try a model or an API feature before you write any code. The tool used to be called Workbench, so you may also see that older name. Playground supports every Messages API parameter and offers templates for features like code execution and web search. When you do move on to programming, the full SDK request shown with each run is what Anthropic says carries straight into your code.